Twelve internal plugins are more than a two-person tools team at a cosmetics brand can maintain. They want to retire the ones that colleagues rarely touch, and the developer has been scanning the responses of `GET /v1/organizations/plugins` for something like a popularity count.

He is looking in the wrong API. The Plugins API inventories and manages plugins in a Claude Enterprise organization: it lists them, publishes plugins and versions, chooses the version that members are served, controls who can use each plugin, and downloads files for review. Reporting on usage, meaning which plugins and skills members use and how often, comes from the Analytics APIs.

The job therefore has two stages. The team uses the Analytics APIs to see which plugins and skills get little use. It then returns to the Plugins API to act, for example with `DELETE /v1/organizations/plugins/{plugin_id}` for a plugin it decides to retire.